**Q: Why does the nda-review skill in Anthropic's commercial-legal plugin care so much about not replacing entire clauses? Surely a clean clause is easier for everybody.**

The skill's argument is about how the counterparty reads the markup. In its view, replacing a clause wholesale signals "we threw out your drafting." It lists three costs: the move is aggressive, the counterparty has to re-read the whole clause, and the parts of their drafting that were fine get discarded along with the rest.

Surgical redlines, by which the skill means striking a word, inserting a phrase or restructuring a subclause, send a different message: "we have specific asks." The nda-review skill holds that these small edits are faster for the other side to read, understand and accept.